**Worked example: who runs the loop?**

A team wants an agent that triages failing tests. An agent is an application that finishes a task by planning its own steps and calling tools that read files, run commands, or edit code, so something has to run the loop of planning and tool calls. The team compares three ways to get one.

**Client SDK.** Their code would call the Claude API directly, in any of the client SDK languages. The tool loop would be theirs to write, or they could hand it to the client SDK's tool runner, which is a beta feature.

**Managed Agents.** Anthropic would host the agent, and the team would configure it through the Claude API. This hosted harness runs the agent loop. Sessions can sit in an Anthropic-managed cloud sandbox, or in a self-hosted sandbox on the team's own infrastructure. Access is through the SDK for their language, the `ant` CLI, or the REST API.

**Claude Agent SDK.** Claude Code's loop would run as a library in a process the team operates, programmed in Python or TypeScript.

The team's service is in Python and they want to operate the process themselves, so they choose the Agent SDK. Two of its capabilities matter for triage. MCP support connects external tools and data sources through the Model Context Protocol, which suits their test results stored outside the repository. Sessions maintain context across exchanges, so a triage can be resumed later, or forked when they want to branch from it.